**`/mcp enable` and `/mcp disable` in Claude Code**

`/mcp enable [server-name]` and `/mcp disable [server-name]` are Claude Code slash commands, enabled in version 2.0.60, for quickly toggling all MCP servers, the servers that supply tools to Claude Code.

```
/mcp enable [server-name]
/mcp disable [server-name]
```

Version 2.0.60 also updated Fetch so that it skips summarization for pre-approved websites.